**The "Locked by your tenant" label in Claude for Government**

**Locked by your tenant** is a marker that can appear on a setting on the organization-level Config page of the Claude for Government admin portal. It tells an organization owner that the setting is outside their control. Only a tenant administrator, who works at the tenant level above the organization, is able to change a setting that carries this marker.